Windows users and macOS users of Claude Cowork can turn to the same plugin for the "RPC error: process with name already running" bug. The marketplace listing states that the plugin, which finds and clears orphaned session processes, "Works on Windows and macOS." The plugin with this two-platform support is called Cowork Session Fixer.